`/legal-builder-hub:cold-start-interview` is the first-run command of the Legal Builder Hub plugin in Anthropic's `claude-for-legal` repository. The interview is also the plugin's starter pack recommender. It asks about the user's practice type, industry, team size and tooling comfort, then recommends a starter pack of community legal skills that match those answers. The skills the user picks from that pack are then installed.

```
/legal-builder-hub:cold-start-interview
```